Some subscribers of a gardening newsletter received the same issue twice. The developer traced it to a night when the server ran out of memory while a Claude Managed Agents (beta) agent was sending mail through a custom tool, a function executed by her Python client.

Her client is built on Anthropic's reference custom tool loop, which can restart by working out each call's state from the session's events. One consequence is that a tool that was running when the process died runs again after the restart. Custom tools used with this loop must therefore be safe to repeat.

The fix belongs in her own `call_tool(name, input)` function, which executes the tools. For the newsletter, the mail function can note each recipient it has already served for an issue and skip those addresses on a second run.